**I'm writing a parser for invite responses from the Claude API. Are the timestamps Unix seconds?**

No, they are RFC 3339 datetime strings. The `BetaOrganizationInvite` object, returned by Create Invite (`POST /v1/organizations/invites`, beta organization API), has three time fields. `invited_at` says when the invite was created and `expires_at` says when it expires; both are strings. `accepted_at` says when the invite was accepted and is either a datetime string or null, so give that field a nullable type in your parser. Example values:

```json
{
  "accepted_at": "2019-12-27T18:11:19.117Z",
  "expires_at": "2024-11-20T23:58:27.427722Z",
  "invited_at": "2024-10-30T23:58:27.427722Z"
}
```

These sample values differ in the number of fractional-second digits, so don't hard-code one length.